The `dpa-review` skill in the privacy-legal plugin of Anthropic's claude-for-legal repository gives Claude an order for redline edits to a Data Processing Agreement. Claude is to replace a word before a phrase, replace a phrase before a sentence, restructure a subclause before replacing the sentence, and replace a sentence before replacing the clause. A whole clause is replaced only when the counterparty's version is so far from the team's position that surgical edits would be harder to read than a fresh draft. In that case the transmittal must say so.